**Q: What's supposed to happen when I type "catch me up on the business"?**

With the business-pulse skill in Anthropic's small-business plugin, Claude is told to start at once. It dispatches all of its tool calls in parallel and presents the pulse, a briefing on the business, in a single response. The skill's gotchas file shows the intended exchange like this:

```
Owner: "catch me up on the business"
Claude: [immediately dispatches all parallel tool calls]
        → presents pulse in one response
```

The file contrasts this with a bad version in which Claude first asks whether it should check QuickBooks for the cash balance and whether it may look at the HubSpot pipeline. The owner's request already counts as implicit approval for those data pulls.